Deleting the artifact of a design system moved from standalone Claude Design removes its link, version history, comments, and any changes or sharing made in Claude. The design system can't be moved again if deleted when:

- its owner has left the organization;
- someone other than the owner would do it (an admin or the Primary Owner can delete the artifact but can't move the design system);
- Artifacts, Design systems, or Claude Design is off for the organization or the owner's role, or a payment is past due;
- the plan is Free;
- the organization has the HIPAA-ready configuration.

Contact support first if unsure.